# Decision guide: which setting controls which visual output

Claude Desktop on third-party (3P) shows several kinds of visual content, and each has its own managed-configuration control.

**To remove Claude's drawings:** add `mcp__visualize__show_widget` to `disabledBuiltinTools`. Drawings are the charts, diagrams, and question forms that Claude can place in a conversation without an approval prompt, in version 19.9903.0 or later. The app itself serves the frame for each one.

**To remove Claude Code's charts:** add `mcp__easel__chart` to `disabledBuiltinTools`. This is Claude Code's own chart tool, available in version 19.28495.1 or later in a Code session on a macOS or Linux device, or over SSH on a macOS or Linux host. Sessions on Windows or in WSL have no such charts.

**To offer ready-made cards:** set `mcpAppWidgetsEnabled` to `true` in version 20.10192.0 or later. Claude can then also answer with a card such as a comparison, a quiz, an itinerary, or a list of products. Cards are off by default, and an OpenTelemetry collector that records Claude's responses doesn't get them in its records.

**To block icon, artifact-preview, and connector-widget fetches:** set `disableNonessentialServices` to `true` (the default is `false`). Non-essential services include connector and website icons, the sandboxed iframe for interactive artifact previews, and the sandboxed iframes for MCP Apps, the interactive widgets that connectors can display. This key is the wrong choice for removing drawings, because it leaves them on.

**In organizations managed from the Enterprise Admin Console:** two outcomes follow from the organization's terms. Claude doesn't draw when the organization is HIPAA-ready, and Claude Code's chart tool is off when the organization has zero data retention.